**Decision guide: a formula in a 3-statement template looks wrong**

Anthropic's 3-statement-model skill, in the model-builder plugin of the anthropics/financial-services repository, tells Claude how to diagnose formulas in Excel templates that link the Income Statement, Balance Sheet and Cash Flow Statement.

**Are some inputs still empty?** Pre-built formulas that reference unpopulated cells can show #REF! or #DIV/0! temporarily, until every input is complete.

**Is the error #REF!?** The skill associates it with broken links to external files or with deleted ranges. It warns never to delete rows or columns without checking formula dependencies on all tabs.

**Is it #DIV/0! in an early period?** Division by zero is a common issue in periods before revenue ramps.

**Is there a circular reference warning?** It may be intentional for interest calculations.

**Do results go wrong when a formula is copied across periods?** Look for mixed absolute and relative references.

**Does one projection column differ from the others?** Ctrl+\ finds differences between formulas.

**Is the result simply unexpected?** Trace the formula's precedents, the cells that feed it, to find a missing or incorrect input.

Before template outputs are relied on, the skill calls for six integrity checks:

| Check | Method |
|---|---|
| Trace precedents | Use Formulas → Trace Precedents to verify that a formula references the correct inputs. |
| Trace dependents | Verify that key inputs flow to the expected output cells. |
| Evaluate formula | Step through complex calculations with Formulas → Evaluate Formula. |
| Check for hardcodes | Projection formulas should reference assumptions and contain no hardcoded values. |
| Test with known values | Enter simple test values and confirm the expected results. |
| Cross-tab consistency | Confirm that the same formula logic applies across all projection periods. |